After upgrading the main model of a structural-engineering calculator to Claude Fable 5.2, its developer gets a 400 `invalid_request_error`. The calculator is set up so that the main model can ask Claude Mythos 5.1 for a second opinion, and that part was left alone.

This setup is the advisor tool, which is in beta: an executor model does the work and consults an advisor model. The advisor must be at least as capable as the executor. A Claude Fable 5.2 or Claude Mythos 5.2 executor therefore accepts only `claude-fable-5-2` or `claude-mythos-5-2` as its advisor. Any other model, including Claude Fable 5.1 and Claude Mythos 5.1, produces that error.

The fix is to set `model` in the advisor tool definition to one of the two IDs, in new conversations. A Claude Managed Agents agent with an advisor has the same requirement: update the advisor's `model` when changing the agent's model.